A data analyst is copying a very long agent session into a spreadsheet. He tried asking for 5,000 records in one request, then began guessing page numbers to reach the rest.

Neither approach matches how the Claude API's List Events endpoint for Managed Agents sessions (beta) paginates. The optional `limit` query parameter is an int32 with a maximum of 1000, so 5,000 is out of range. The optional `page` parameter is not a page number. It is an opaque cursor, a string that he copies unchanged from the `next_page` value of a previous response.

```
GET /v1/sessions/{session_id}/events?limit=1000
GET /v1/sessions/{session_id}/events?limit=1000&page={next_page}
```

The first request omits `page`. Each later request passes along the `next_page` value that the response before it returned, and the analyst appends each `data` array to his export.